A desktop note-taking tool launches a local Model Context Protocol (MCP) server over stdio and holds two subscriptions. Wei, its author, opens the second one and treats the very next message as its confirmation. Now and then that message is a file update for the first subscription, and his code reports a protocol error.

The server is behaving correctly. MCP 2026-07-28 requires `notifications/subscriptions/acknowledged`, the server's confirmation of a `subscriptions/listen` subscription, to come first for that subscription. On stdio every subscription shares one channel, so the ordering is defined per subscription ID and not per channel. Messages that belong to other subscriptions MAY be interleaved before the acknowledgment. Wei fixes his reader: it looks at `io.modelcontextprotocol/subscriptionId` in `params._meta`, passes messages for the first subscription to their usual handler, and keeps waiting for the acknowledgment that carries the second subscription's ID.